**One MCP server list for everyone, or one per user**

An admin deciding where to define MCP servers for the Claude Office add-in has two places. Lists that differ by user come from the bootstrap endpoint that the customer hosts, while a single org-wide list goes into the manifest. For the manifest route, the JSON travels as a shell argument to the `claude-for-msft-365-install` plugin's `build-manifest.mjs`, so it needs single quotes around it:

```bash
mcp_servers='[{"url":"{{gateway_url}}/deepwiki/mcp","label":"DeepWiki","headers":{"Authorization":"Bearer {{gateway_token}}"}}]'
```

The manifest key that carries the shared list is `mcp_servers`.